An intern at a community radio station signs in and points Terraform at the playlist-curation agent. Reading its configuration works. Changing the agent's environment gets refused, even though the login has the default scopes.

Scopes aren't the issue. When the Anthropic Terraform provider uses a login on the Claude API, it acts with the signed-in person's own role, and the intern has the user role. A lower role such as user or billing can read Claude Managed Agents agents, deployments, vaults, vault credentials and environments. Creating, changing or destroying them needs at least a developer role, and the API refuses those changes otherwise.

The station doesn't have to promote the intern across the whole organization. The developer role can be held either in the organization or in the workspace that the login acts in, and in that workspace the Workspace Limited Developer role also counts.